**Q: New to the Python SDK. After `client.messages.parse()` returns, can I use `parsed_output` right away, or could it be missing?**

It can be missing. `messages.parse()` validates a Claude API structured-output response against your schema, and in both the Python and TypeScript SDKs it has two failure behaviors to plan for. If the JSON is cut short, the call raises an error, so wrap it in error handling. If the response's `content` is empty, `parsed_output` is null, so test it before reading any field.

Both conditions can occur on Claude Opus 5.6 and Claude Sonnet 5.6 when `stop_reason` is `schema_enforcement_failed`, meaning the output never matched the schema. That response is a billed 200 that should be discarded. Look at `stop_reason` before relying on the parsed value.